The ID of a deleted chat shows up twice in the response from the Claude API's Delete chat compliance endpoint (`DELETE /v1/compliance/apps/chats/{claude_chat_id}`), and the two copies are always identical. The field to use is `claude_chat_id`. The duplicate is named `id` and is deprecated, so a client that still reads `id` can switch to `claude_chat_id` and get the same value.